`max_tokens` and the session budget are easy to confuse, but on Claude Platform they limit different things. `max_tokens` bounds how long one response can be. A session budget bounds what a single Claude Managed Agents session can spend, with the amount given in cents ("500" is $5). Neither stands in for the other, so each should be set where it applies. Behind both sits the workspace spend limit, which serves as the final backstop.